"Will I get five digests at once when I turn it back on?" asks the developer of a stock-photo marketplace. His agent compiles a daily digest of new uploads, and he put it on hold Monday through Friday during a database migration.

He won't. The agent runs as a scheduled deployment in Claude Managed Agents (beta, header `managed-agents-2026-04-01`), which starts sessions on a cron schedule, and he resumes it with the Python SDK:

```python
client.beta.deployments.unpause(deployment.id)
```

Unpausing picks the schedule up at its next scheduled occurrence. The five triggers that fell inside the pause are not backfilled, so no catch-up sessions start and those days produce no digests. If he wants a session now instead of waiting for the next occurrence, a manual run with `client.beta.deployments.run(deployment.id)` creates one immediately.